The `/effort ultracode` command in Claude Code turns on ultracode, the setting under which Claude plans a dynamic workflow (a script orchestrating many subagents) for each substantive task. It behaved differently before v2.1.284. In those earlier versions the command set the session's effort level to `xhigh`, and `/effort ultracode off` failed with `Invalid argument`. From v2.1.284, ultracode works at whichever effort level the session runs at, and `/effort ultracode off` turns it off.